**Questions and answers on the Cortellis Regulatory MCP**

*What does the Cortellis Regulatory MCP connect Claude to?*
It links Claude with global regulatory content from Insira. The Claude marketplace listing, which is titled Cortellis Regulatory Intelligence, describes that content as trusted and human-curated.

*Who is it built for?*
Life sciences teams and regulatory teams are the intended users of the connector.

*What can those users do with it?*
They can reach subscribed and licensed content, find their way through complex guidances, and keep track of regulatory changes. All three activities take place directly within Claude.

*Which benefits does the listing claim?*
In the listing's words, the connector "delivers fast, transparent, and compliant insights". The listing ties those insights to three outcomes for users: accelerated research, reduced manual effort, and better-informed decisions.

*How many tools does the connector list?*
It lists one tool, and the exact name is `Cortellis_Regulatory_Intelligence_Agent`. The identifier is the title of the listing with the word Agent added and underscores between the words.

*Which statements are the listing's own judgments?*
The terms "trusted" and "human-curated" are how the listing characterizes Insira's content, and "fast", "transparent" and "compliant" are how it characterizes the insights that the Cortellis Regulatory Intelligence connector delivers.